**Q: My coworker's Claude Code seems to have tools that mine doesn't. How do I see what I've actually got?**

Differences like that are expected, because the exact tool set in Claude Code depends on your provider, platform, and settings. WebSearch, for example, isn't available on Amazon Bedrock.

To check what's loaded in a running session, ask Claude directly:

```text
What tools do you have access to?
```

The reply is a conversational summary. When you need the exact names of tools that come from MCP servers, which are the external servers you connect to add custom tools, run `/mcp` instead.